# Refusing an address before the driver ever loads it

A choir's sheet-music finder, written in TypeScript, should open only a few publishers' sites. The developer has a boolean helper, `isAllowed(url)`, and scatters calls to it through the page-loading code.

The browser toolset in Anthropic's TypeScript SDK (beta, also in Python) accepts a URL policy, a function that the SDK runs on `navigate` URLs. It returns `void`, and it refuses an address by throwing `ToolError`:

```typescript
import { type BetaURLContext, ToolError } from "@anthropic-ai/sdk/helpers/beta/toolsets";

function urlPolicy(ctx: BetaURLContext, url: string): void {
  if (!isAllowed(url)) {
    throw new ToolError(`blocked: ${url} is not on an allowed host`);
  }
}

const browser = new MyBrowser(backend, { urlPolicy });
```

`MyBrowser` is your subclass of `BetaAbstractBrowserToolset20260801`, and `backend` is your browser wrapper. Without a policy the SDK checks no URL. Even with one, a clicked link or a redirect can reach loopback, link-local or private addresses, so also intercept requests in the driver.